Lena maintains an open-source charting library and had Claude Code build a page comparing three rendering options. She wants feedback from forum members, most of whom have no Claude account, and she was about to rent hosting for a single page.

Her page is a Claude Code artifact, a live web page on claude.ai (available on Pro, Max, Ultra, Team, and Enterprise plans), and public sharing covers this case. Lena opens the artifact in her browser, uses the **Share** control in the page header, and shares it publicly. Anyone on the internet can open the resulting link, and no claude.ai sign-in is required.

If Lena were doing this from a company account on a Team or Enterprise plan, the decision wouldn't rest with her alone, because an Owner controls public sharing on those plans.